**Self-hosted sandbox for Claude Managed Agents: my own machines, or a third-party provider. Either works, correct?**

Correct, you have both options. A self-hosted sandbox, meaning a sandbox you control where Claude Managed Agents runs its tools, can run on your own infrastructure. Alternatively, a managed provider can handle the compute and isolation for you. Anthropic's May 19, 2026 announcement of the public beta gave Cloudflare, Daytona, Modal, and Vercel as examples of such providers. In either case, tool execution happens in an environment you configure, while the agent loop remains on Anthropic's infrastructure.